Despite its name, the last event of a Claude API stream read over raw HTTP does not say why generation stopped. That Server-Sent Event (SSE) is `message_stop`, and its whole payload is `{"type":"message_stop"}`. A parser that wants a value such as `"end_turn"` has to capture it one event earlier, from the JSON shown here:

```
event: message_delta
data: {"type":"message_delta","delta":{"stop_reason":"end_turn"},"usage":{"output_tokens":12}}
```

The field to read is `stop_reason`, nested in the `delta` object of `message_delta`.